**Moving to chart 3, or finding no place for connect tokens**

You want Helm chart 3 for a Claude Enterprise MCP tunnel (the chart address contains `tunnel`), but setup stops with `this release runs chart 2.x, and this is chart 3.x`. Or an Owner opens a tunnel's page in claude.ai and finds that **Connect tokens** isn't there, because the tunnel dates from the research preview. The two situations lead to one procedure, "Upgrading from research preview". For the chart error, follow it with a new `values.yaml`.